Work that took hours or days may be finished with minimal human intervention, and single AI agents were expected to turn into coordinated teams of agents. Both statements were forecasts for 2026, part of a prediction that the year's gains would go far beyond incremental improvements to existing tools or models. Anthropic made them in its 2026 Agentic Coding Trends Report.